**Transcripts and Safety Cases and the daily check**

Transcripts and Safety Cases are objects that a customer-owned storage bucket can receive on the Claude API. If only the IAM roles for Transcripts and Safety Cases fail, Anthropic's daily check can still pass. In that case both storage events from organization webhooks (beta), `external_storage.failed` and `external_storage.recovered`, might be missed, and the bucket's `status.healthy` field in the Admin API might not change. Watch for those objects in the bucket yourself.